**Sealed Safety Data storage** and **Safety Case and Transcript storage**, the two Enterprise Frontier Safeguards (beta) storage settings of a Claude Platform workspace, can point to the same bucket. You can make that selection when you first save or at a later time. An Amazon S3 bucket qualifies if it can receive Transcripts and Safety Cases. For a Google Cloud Storage bucket, the Data retention page has to show the **Safety Case and Transcript storage** setting.